An identity administrator at a manufacturing company is sorting the groups in its Claude Enterprise tenant. Some arrived from the company's identity provider and others were made by colleagues, and he has been guessing which is which from naming habits.

The `RBACGroup` object of the Claude API answers this in its `source_type` field, which tells how the RBAC Group was created. It has two values:

- `"direct"` marks groups created directly, for example in the organization's admin settings or through the API with `POST /v1/organizations/rbac_groups`.
- `"scim"` marks groups provisioned by the identity provider.

Reading this field replaces his guesswork. Groups from the admin settings and groups from the API share the value `"direct"`, so the field does not separate those two. The RBAC Groups API is for Claude Enterprise organizations only.